An upgrade memo for a campsite-reservation platform sets Claude Opus 5 beside Claude Opus 5.5, and a colleague asks whether the older model was tested under a tighter limit on reply length. In Anthropic's SWE-bench Pro measurements, it was not. The output cap, a ceiling on tokens per turn, was 16,384 for the Claude Opus 5 runs and the same for the Claude Opus 5.5 runs that followed on September 19 to 20, 2026.

The memo should also state the sample behind each Claude Opus 5 number. All of its runs took place on August 4, 2026. The figure at its default effort (the setting that trades cost for intelligence) averages two runs, while the `low` figure comes from one.

For the platform's own upgrade test, the developer can copy that practice: hold the cap constant across both models and note the runs per setting.